To go to a given genomic position and zoom in on the variants, genes or regions there, a user with Claude Science added selects a `.vcf`, `.bed`, `.gff3` or `.gtf` result in a Claude chat on a computer, which shows it as genome tracks. Searching through aligned sequences or recoloring them works with a different set of formats, `.aln`, `.sto` and `.afa`, which Claude Science displays in its sequence alignment viewer.